A consultant is about to spend a week writing detailed workflow instructions for Claude. Some of her clients use other AI platforms, and she worries that the effort will be useful in only one place.

Anthropic addressed portability on December 18, 2025 by publishing Agent Skills as an open standard. Skills are repeatable workflows taught to Claude, and Anthropic's stated belief is that they, like MCP, should be portable across tools and platforms: "the same skill should work whether you're using Claude or other AI platforms." Anthropic said that it had been collaborating with members of the ecosystem and was excited to see early adoption of the standard. For the consultant, this is the stated goal and an early stage of adoption as of that date, so she should check each client's platform.